**Finding the recurring tasks you set up in Claude**

After asking Claude for a Monday summary or a daily briefing, you may later want to change or stop it. Three routes lead to the management view: the left sidebar, the **Explore** area, and the address claude.ai/scheduled-task. In the sidebar and under **Explore**, the entry to select is named **Scheduled**. The direct address is useful when that entry isn't visible. These steps apply to users on paid Claude plans, where scheduled tasks are available.